**A memory reads differently than it did last week**

When the text of one memory has changed unexpectedly, its change log is the place to look. Claude Managed Agents memory stores (beta) record a version for every mutation, and that history belongs to the whole store. To see only the entries for the memory in question, ordered from latest to earliest, filter the Python call `memory_versions.list` with `memory_id`:

```python
versions = client.beta.memory_stores.memory_versions.list(
    store.id,
    memory_id=mem.id,
)
for version in versions:
    print(f"{version.id}: {version.operation}")
```

Past versions might be deleted after 30 days, so older entries can be missing.